A service manager at a car dealership keeps hearing about a software vendor whose voice assistants answer the dealership's phones, and she wants to know what kind of company it is before taking a meeting. The vendor is Impel. Anthropic's customer case study on Impel describes it as a medium-sized automotive company in North America that builds vertical AI solutions, meaning AI specialized for one industry, for automotive dealers and OEMs (the vehicle manufacturers). Its products include digital voice assistants that field dealership calls. Impel has nearly 500 employees, and more than 150 of them are customer-facing reps who sell and support its products. The case study itself covers how Impel uses Claude inside the company, including an agent that lets those reps practice hard dealer conversations in advance.